**A review checklist for code that serves Claude's memory**

Three questions belong in a review of code that runs file operations for Claude. Does it cover each memory command? Does it turn away any path that falls outside `/memories`? If it began as Anthropic's Go, PHP or Ruby sample, has the demonstration in-memory store been replaced with real storage? The second question deserves extra care for copied code, because those three samples skip path validation and a production version must supply it. The code under review is the handler for the Claude API memory tool, and the check it needs guards against path traversal.